Two developers run the same agent script and see different behavior around tool approvals. Farah never wrote anything about approvals in the script, so she assumed it would act identically on both machines.

The script uses the TypeScript Agent SDK, where the `query()` option `permissionMode` sets the session's permission mode. The option itself defaults to `undefined`. When it is omitted, something else can set the mode, such as a `permissions.defaultMode` setting. Only if nothing else sets one does the session start in `default`. A `permissions.defaultMode` entry in her colleague's settings would account for the difference.

Farah can state the mode she wants in code:

```typescript
import { query } from "@anthropic-ai/claude-agent-sdk";

for await (const message of query({
  prompt: "Tidy the imports",
  options: { permissionMode: "default" },
})) {
  console.log(message);
}
```

The option's type is `PermissionMode`, and `'plan'` is another value it accepts.